A recommendation in a growth pulse report has to do more than name a task. It also explains why the task matters by citing the number behind it, and it states what taking the action is worth. The action itself appears first, in bold. This three-part form governs every entry under the heading "Do these three things" in the output template that Anthropic wrote for the growth-pulse skill of its Small Business plugin.